A DevOps engineer is asked to give the team's ticket bot access to a code repository. Before handing over a token, he wants to know what a malicious ticket could make the bot do.

In the Linear × Claude Managed Agents bridge quickstart (anthropics/claude-quickstarts), the agent has the full toolset, including `bash` and web fetch, under the `always_allow` policy. Its sandbox has unrestricted egress, and no person approves any step. Because issue text can be written by anyone in the Linear workspace, skill.md says to treat it like running a script a stranger wrote.

In practice, secrets stay out of the sandbox. If a repo is mounted or MCP tools are added, their credentials should be scoped to what a hostile issue should be able to touch. Networking can be switched to `limited` with an allowlist in `environments/linear-assistant.yaml`.